A developer at a bike-rental company wrote a short Python loop so an agent could call the company's own booking lookup. It worked on a laptop, but in production the connection dropped overnight and bookings stopped being answered.

That loop is the basic pattern in Claude Managed Agents (beta): it reads the session's event stream and answers each `agent.custom_tool_use` event according to `evaluated_permission`, the field that says `allow`, `ask` or `deny`. The pattern has three gaps. It doesn't handle dropped streams or restarts. It doesn't answer confirmation requests for built-in or MCP tools. And when a call closes while a person is still approving it, for example after an interrupt or another client's denial, the loop runs the tool anyway.

For production code in Python, TypeScript or Go, the SDK's tool runners are worth considering, because they reconnect for you. The alternative is writing reconnection logic yourself.